**Q: I keep seeing "prompt caching" mentioned for Claude. What is actually being cached? The answers?**

What gets stored is the computational work Claude does on the messages you send, not the answers. Normally that processing would be repeated on every request. With prompt caching, Claude keeps the work it did on a portion of your input so that a follow-up request containing the same content can reuse it.

The payoff comes in two forms: requests that use cached content cost less, and they run faster. If your application sends the same long prompt to Claude again and again, for example a lengthy text with a request to summarize it, the later requests can skip reprocessing that text. The content has to be identical for the reuse to happen.